# Choosing how tools reach a self-hosted Claude Code session

Self-hosted environments, in public beta on Team and Enterprise plans, run Claude Code cloud sessions on runners you deploy inside your network. Connector tools are an exception to that locality. These are the claude.ai connectors, such as GitHub, Slack, and Linear, and Anthropic calls them from its own infrastructure. When Claude uses one in a self-hosted session, the traffic goes through `api.anthropic.com` and does not originate on your runner. Three goals lead to three different setups.

**Tool traffic must stay inside your network.** Use local MCP servers. Run the equivalent tools on the runner image in place of the connectors.

**A particular connector should be absent from self-hosted sessions.** Filter it with the `allowedMcpServers` and `deniedMcpServers` policy settings. Claude Code applies both settings to three kinds of server:

- connectors that Anthropic delivers
- servers you seed from the runner host
- servers that users add

**You want a URL-based allowlist and still want connectors.** Because the policy covers all three kinds, an allowlist written with only your other servers in mind blocks the delivered connectors too. Add entries that match the Anthropic proxy paths for delivered connectors:

- `https://api.anthropic.com/v2/ccr-sessions/*`
- `https://api.anthropic.com/v1/code/sessions/*`
- `https://api.anthropic.com/v1/code/mcp/*`

These entries keep connectors available, and Anthropic still makes the connector calls from its own infrastructure. An operator whose requirement is about where tool traffic originates needs the first option, local MCP servers on the runner image.